"Beta Service" is the label Anthropic applies to Claude Platform OAuth, including linked billing and the tools for managing linked customers. It means prerelease software. Use of it falls under your agreement with Anthropic, for example the Commercial Terms of Service, together with the Service Specific Terms. While the beta lasts, Anthropic can change the endpoints, the parameters and the way they behave, and the service might not be suitable for production use.